# Code review: formatting setting changes from the compliance activity feed

A Python script turns items from the `data` array of the Claude Compliance API's `GET /v1/compliance/activities` response, parsed as dictionaries, into log lines. The submitted version:

```python
def describe(activity):
    for u in activity["updates"]:
        print(u["previous_value"] + " -> " + u["current_value"])
```

**Not every setting change has an `updates` array.** That array belongs to `claude_organization_settings_updated`, which records updates to organization settings. The "Let Claude work across apps" setting has two activity types of its own: `org_work_across_apps_enabled` when it is turned on and `org_work_across_apps_disabled` when it is turned off. On those, `previous_value` and `current_value` sit directly on the activity, and they are optional booleans or null.

**The values are not always strings.** In an `updates` entry, `previous_value` is the setting's value immediately before the change and `current_value` is its value immediately after. A `name` entry, for the organization name, holds strings or null. A `capabilities` entry holds arrays of strings or null, so concatenating them with `" -> "` fails. Both fields are optional, which also makes direct indexing unsafe.

**The output omits which setting changed.** There are 190 possible entry kinds, including `redact_content` for content redaction, so the entry's `type` belongs in the line.

The revision:

```python
ACROSS_APPS = {"org_work_across_apps_enabled", "org_work_across_apps_disabled"}

def describe(activity):
    kind = activity.get("type")
    if kind in ACROSS_APPS:
        print(kind, activity.get("previous_value"), "->", activity.get("current_value"))
    elif kind == "claude_organization_settings_updated":
        for u in activity["updates"]:
            print(u.get("type"), repr(u.get("previous_value")),
                  "->", repr(u.get("current_value")))
```

Using `repr` prints strings, lists and `None` alike without a branch per entry kind.